A developability profile of designed binders needs a sequence-level table: size, pI and net charge, GRAVY, A280 measurability, cysteines, liability motifs and where they fall, hydrophobic and charged windows, and candidate protease sites. In Anthropic's binder-gauntlet skill (anthropics/life-sciences repository), that table for Part B comes from a standard-library-only script, `${CLAUDE_SKILL_DIR}/scripts/sequence_profile.py`. Sequences, whether one or many, go in through a FASTA file or the `--seq` option, and each design gets its own row, written as CSV or, with `--json`, as JSON.